**I put `allowedMcpServers` in managed settings, so developers can't approve their own MCP servers in Claude Code anymore. Correct?**

Not on its own. `allowedMcpServers` is valid in any settings file: user (`~/.claude/settings.json`), project (`.claude/settings.json`), local (`.claude/settings.local.json`) or managed. For servers users add, Claude Code combines the entries from all of those files into a single allowlist, so a developer can add an entry in a personal file and widen what is permitted.

The merge stops when `allowManagedMcpServersOnly` is set. To keep users from adding entries, deploy both keys, `allowedMcpServers` and `allowManagedMcpServersOnly`, in managed settings. With the second key set to `true`, Claude Code reads the allowlist from managed settings alone.